`client.Messages.New` and `client.Messages.NewStreaming` are the two calls in the Anthropic Go SDK that send an `anthropic.MessageNewParams` value to the Claude API. They differ in what they return: `New` yields a message and an error, whereas `NewStreaming` yields one stream value whose error is read with `stream.Err()`. Each takes a context first, such as `context.TODO()`, and cancellation in the SDK is context-based.

```go
params := anthropic.MessageNewParams{
	Model:     anthropic.ModelClaudeOpus5_6,
	MaxTokens: 1024,
	Messages: []anthropic.MessageParam{
		anthropic.NewUserMessage(anthropic.NewTextBlock("Define entropy.")),
	},
}

message, err := client.Messages.New(context.TODO(), params)

stream := client.Messages.NewStreaming(context.TODO(), params)
```